To let sessions reach particular S3 buckets and nothing wider, scope access in two places. On the AWS side, write the grants bucket by bucket and prefix by prefix, and leave S3 Block Public Access on. On the proxy side, name every bucket's own S3 host in the `allowed_hosts` field of the secrets file entry that holds the AWS identity. These are the data limits for Claude Code's self-hosted Agent Proxy when it signs sessions' S3 requests through `identity: aws_credentials`.